Teams that maintain Agent Skills need to see how a Skill changed over time, have changes reviewed, and undo a bad edit. Source control meets all three needs, and Skills fit it well because each one is a directory made of a `SKILL.md` file and whatever files are bundled alongside it. Such a directory corresponds to a tracked folder in a repository. The practice, then, is to store Skill directories in Git, which supplies history tracking, pull request review, and rollback capability.